To place and receive Zoom Phone calls from inside a customer relationship management (CRM) tool and have the results end up in its records, an integration can put Zoom Phone Smart Embed in the CRM sidebar and write each call's outcome back to the CRM afterwards. The Zoom Phone skill of the partner-built Zoom plugin for Claude, in Anthropic's `knowledge-work-plugins` GitHub repository, calls this pattern the Smart Embed CRM Softphone and lists it first among eight scenarios.